An administrator at a game studio has a list of Claude Desktop settings requested by different teams and a Claude apps gateway running Claude Code v2.1.270. Before editing the `desktop` block of each policy in `gateway.yaml`, where Claude Desktop settings are set directly, she wants to know which requests her server can handle today.

Several keys and values need a minimum Claude Code version on the gateway server:

- v2.1.260 or later: `userPluginMarketplacesEnabled` and `userPluginUploadsEnabled`
- v2.1.281 or later: `blockReadsOutsideWorkingDirectories`, `disableBypassPermissionsMode`, `configRecheckIntervalMinutes`, `sshClientPath`, the `required` value of `microsoftAuthBroker`, and the `continuousAccessEvaluation` field of a Microsoft 365 `managedMcpServers` entry
- v2.1.293 or later: `sshTransport`

At v2.1.270 her gateway meets the requirement for the two plugin keys only. Upgrading to v2.1.293 or later covers all three groups. Members' Claude Desktop versions are a separate check, since each key is first read by a particular release.